**Normalized coordinates from a pre-resized image**

Normalized coordinates express a position as a fraction of an image's width and height. Produce them in your own code from the pixel coordinates that the Claude API returns. When you resized the image yourself to fit the model before uploading, divide x by the width and y by the height of the file you sent. Don't use the dimensions of the original, pre-scaling image. Don't use the padded dimensions either, meaning the size after Claude extends the bottom and right edges to a multiple of 28 pixels.